**Finding when an RBAC Group was made or changed**

To learn when an RBAC Group in a Claude Enterprise tenant came into existence or last changed, a client reads RFC 3339 timestamp strings such as `"2024-10-30T23:58:27.427722Z"` from the `RBACGroup` object that the Claude API returns. The creation time is in `created_at`, while the time of the most recent update is in `updated_at`. Only Claude Enterprise organizations can use the RBAC Groups API that supplies these values.